**Why is the advisor call's `input` empty?**

*I logged a Claude API response and found a `server_tool_use` block named "advisor" with nothing in `input`. Shouldn't the model be passing a question? Did I misconfigure it?*

An empty `input` is the expected shape. Once the advisor tool (beta) is in your `tools` array, the executor model, which is the one handling your request, determines when to call it, as it would with any other tool. It makes the call by emitting a `server_tool_use` block with `name: "advisor"` and an empty `input`. That block only signals timing: the executor wants guidance now. The server supplies the context to the advisor model, the higher-intelligence model being consulted, by giving it the executor's transcript.